# Anatomy of the Infringement Triage Memo

Every mode of the ip-legal plugin's `infringement-triage` skill, in Anthropic's claude-for-legal repository, uses one memo template. The memo opens with the work-product header taken from the `## Outputs` section of `~/.claude/plugins/config/claude-for-legal/ip-legal/CLAUDE.md`. The title and the result line look like this:

```markdown
[WORK-PRODUCT HEADER]

# Infringement Triage — [Trademark | Copyright | Patent | Trade Secret] (NOT A FINDING)

**Triage result:** [GREEN / YELLOW / RED — one sentence why]
```

Between those two lines sits a warning. It says that acting on a triage without attorney review is how companies end up on the wrong side of fee awards, Rule 11 sanctions, declaratory-judgment actions and enhanced damages.

Six sections follow: Posture and scope; Factor analysis; Defenses and thresholds; What cuts which way — summary; Recommended next steps; and Citation verification. The first records whether the party is senior or accused, the right at issue, the jurisdiction, the legal framework applied, the statute of limitations or laches status, and the exhibits reviewed.

The summary section is a table:

```markdown
| Factor | Flag | Direction (senior / accused / mixed) |
|---|---|---|
| [factor 1] | [note] | [direction] |
```

Directly after the table, the memo states "This skill does not conclude" and notes that attorney judgment is required before anyone acts.

The final section requires that each case, statute, registration number, claim quote and exhibit cited be verified against the authoritative source before reliance. Because jurisdictional tests vary by circuit and change over time, the current controlling authority has to be confirmed as well.